List the latency tricks an application already uses on the Claude API. Does it route between models, change top-level effort or thinking partway, or edit `system` or `tools`? Does it hedge or retry, so that one call goes out twice? Each of these clashes with a message thread, the feature that sends only new messages after the first call while keeping part of the request fixed. Verify each against the thread's field rules and the features it does not support.